"Where does the second model go?" A developer building a code-migration bot wants a cheaper model to rewrite files and a smarter one to weigh in on the approach. He is used to requests that name a single model.

With the Claude API's advisor tool (beta, server-side), a request has two `model` fields at different levels. The top-level `model` sets the executor, the faster, lower-cost model that generates most of the tokens. The `model` inside the advisor tool definition sets the advisor, the higher-intelligence model consulted for planning.

This request excerpt makes Claude Sonnet 5 the executor and Claude Opus 5.6 the advisor:

```json
{
  "model": "claude-sonnet-5",
  "tools": [
    {"type": "advisor_20260301", "name": "advisor", "model": "claude-opus-5-6"}
  ]
}
```

The order matters, because the advisor must be at least as capable as the executor.